A university department's technology coordinator has heard that a restricted role in Claude Enterprise can now carry full admin rights, but he can't tell where the switch is or who is affected once he flips it.

The setting is Owner access, announced by Anthropic in beta on October 20, 2026. He finds it in Organization settings > Roles, on the Permissions tab of the custom role he wants to change. Once Owner access is turned on there, people in that role's groups get full admin access.

That access comes under the rest of the role's limits: the role continues to govern which models, connectors, and features those people use. Two conditions matter as well. Owner access applies to members whose role is set to Custom, and it leaves out anything that only the Primary Owner can do.